Pre-built binaries of rust-analyzer can be downloaded by hand from https://github.com/rust-lang/rust-analyzer/releases, the releases page of the GitHub repository rust-lang/rust-analyzer. This is the "Manual download" method given in the README of rust-analyzer-lsp, the Rust language server plugin for Claude Code that Anthropic keeps in anthropics/claude-plugins-official. It is listed alongside installation via rustup (the recommended method), Homebrew on macOS and Linux package managers.